**`InputRequiredResult`**

`InputRequiredResult` is a type of `Result` in the Model Context Protocol (MCP) 2026-07-28 specification. It indicates that additional input is needed before the request can be completed, and it is returned in the JSON-RPC `result` with `"resultType": "input_required"`. Two fields are optional: `inputRequests`, an `InputRequests` map that the client must fulfill, and `requestState`, an opaque string for the server.

```json
{
  "jsonrpc": "2.0",
  "id": 1,
  "result": {
    "resultType": "input_required",
    "inputRequests": {
      "github_login": {
        "method": "elicitation/create",
        "params": {
          "mode": "form",
          "message": "Please provide your GitHub username",
          "requestedSchema": {
            "type": "object",
            "properties": {
              "name": { "type": "string" }
            },
            "required": ["name"]
          }
        }
      }
    },
    "requestState": "AEAD-protected blob"
  }
}
```